**Briefing: the hooks directory in anthropics/claude-code-playground**

The GitHub repository anthropics/claude-code-playground has a `claude-code/` directory that shows how people on the team actually configure Claude Code. One of its subdirectories, `claude-code/hooks/`, is set aside for hook examples. A hook in this directory consists of one or more scripts registered with Claude Code through `settings.json`. For how hooks work, the directory's README refers readers to the Claude Code hooks documentation at https://docs.claude.com/en/docs/claude-code/hooks.

*Layout.* The directory is organized as one folder per hook.

*Contents of a folder.* Each hook folder holds three things:

1. The hook script or scripts.
2. The `settings.json` snippet that registers the hook.
3. A README based on `_template/README.md`, which explains what the hook does, why the team wrote it and what to watch out for.

*Status of the examples.* The hook examples carry the same caveat as the other Claude Code setups in the repository. The `claude-code/` README says: "These are personal setups shared as-is, not recommendations." An example in `hooks/` therefore records how a team member configured Claude Code.

*Announced addition.* The hooks README listed one item under "Coming soon": a hook setup that reads your `CLAUDE.md` and points out rules that would be more reliable as hooks. It was named there as a planned entry.